**Q: I've done purchasing for years. The inventory-planner skill's "60-day reorder" is just 60 times daily sales, yes?**

A: Not quite. In Anthropic's Small Business plugin, the inventory-planner skill's default target is 60 days of cover plus the vendor's lead time, sized on the 28-day sales rate. For example, an item selling 2 units a day on that rate with a 10-day lead time targets 70 days, or 140 units. That figure is then adjusted for pack size, minimum order quantity and what is already on order. Lead time is included because stock has to last from the day it lands until the next order lands. Leaving it out runs the item short by exactly that many days every cycle.